**Scheduling a workflow in Claude in Chrome**

The clock icon in the Claude in Chrome extension panel schedules a workflow. Clicking it lets the user set when a task such as a metrics pull from analytics dashboards should run. Setting the pull for Monday morning, for example, means Claude has the metrics summary ready before the weekly product sync. Claude in Chrome is available to all paid plan users.